A brand manager at a furniture retailer wants the mockups and presentations that colleagues get from Claude Desktop to match the company's look. The company runs the app through Microsoft Foundry.

The Design and Slides beta on Claude Desktop with a third-party provider, announced November 19, 2026, lets Claude follow a design system. It can come from either of two places: a user adds one on their own computer, or an admin publishes one as a plugin. The brand manager could add the system on his own machine or ask an admin to publish it.

He should check the app version first. Following a design system requires Claude Desktop version 5.11492.0 or later, which is higher than the 4.16336.0 needed for Design and Slides themselves. A colleague on a version in between can create designs and decks, but design system support is not available there.